**Q: I'm writing an MCP server and I found SEP-1319, which is marked Final. I assume "Final" means it's the definitive, up-to-date rule set, so I can just implement from it?**

No. For SEP-1319, the Model Context Protocol (MCP) proposal created on 2025-08-08 to decouple request payloads from RPC method definitions, Final status means the text is preserved as a historical record of the design as it was accepted. Anything changed in the protocol after finalization does not appear in it. When you need authoritative requirements for your server, use the current MCP specification and its changelog. SEP-1319 tells you what was accepted and why, but later changes may have moved past what it shows.